Whether a heartbeat actually extended the lease on a work item is reported directly in the reply from Record Heartbeat, the beta Claude API endpoint used with self-hosted sandbox environments. The answer is a boolean: `true` when the heartbeat succeeded in extending the lease and `false` when it did not. It sits next to `last_heartbeat`, `state`, `ttl_seconds` and `type` in the response object, under the name `lease_extended`.